**Frontmatter comparison in SEP-2640**

The frontmatter check in SEP-2640 (MCP Skills Extension proposal, created 2026-04-23, Final) runs after a host fetches a `SKILL.md` for which it holds an entry from `skills/list` or `skills/get`. The host MUST parse the file's YAML frontmatter and compare it field by field with the entry's `frontmatter` object. This applies both when `resources` is an array (digest-verified) and when it is `"dynamic"` (unverifiable). Any discrepancy MUST count as a verification failure equivalent to a digest mismatch, and the skill MUST NOT be loaded. The check ensures the model receives what the user approved from the listing.